Sticker price, meaning the listed per-token price of a Claude model, does not determine which model is cheapest for a workload on the Claude API. A model with the higher sticker price can turn out to be the less expensive option when it finishes the job in fewer turns. The comparison that settles the question is cost per completed task, which totals everything billed across all the turns that the job needed.